**Policy owner's checklist for narrowing an OpenShell ceiling**

In the `openshell-policy` quickstart of anthropics/claude-quickstarts, a ceiling is the signed file capping the network access of one kind of agent in NVIDIA OpenShell sandboxes. It is narrowed at the Freeze step, after the Discover phase in staging and before the Run phase in production.

- [ ] `policy.yaml`, the starting policy, is committed, `proposals: false` (the default) is set, and the reviewer has been restarted, since it reads `agentpolicy.yaml` only when it starts.
- [ ] The ceiling holds what Discover showed the agent needs, plus room only for what it is expected to need next. A much wider one buys nothing in Run, where nothing can grow into it.
- [ ] Rules are in a form the prover can compare: exact binaries, exact hosts, `protocol: rest` with `enforcement: enforce`, and explicit methods and paths where a host serves more than needed.
- [ ] Hosts carry no wildcards. With OpenShell 0.1.2, an exact host under a wildcard-host ceiling rule gets `exceeds_boundary` and is rejected. The same prover decides no-protocol and `protocol: tcp` rules, but such a rule inside a REST ceiling rule exceeds it.
- [ ] No shell or interpreter is listed unless the task is that program, because a rule also covers every program a listed one starts. Binaries are under read-only paths, never `/workspace` or `/tmp`, where the agent controls what the binary is.
- [ ] The ceiling is signed again and checked:

```sh
make sign PROFILE=<name> KEY=<file> SIGNER=<you@corp>
make check
```

- [ ] Sessions already running have been stopped. A changed ceiling or starting policy reaches new sandboxes only. An existing sandbox keeps its rules until its session's next work item, when it is checked against the ceiling and not the new starting policy.